The FXMacroData plugin in the Claude marketplace comes with three skills, named fxmacrodata, macro-evidence and research-provenance. The fxmacrodata skill covers using FXMacroData tools for currency and economic data. The macro-evidence skill covers macro research backed by explicit source evidence. The research-provenance skill covers preserving source, revision and publication-time evidence in macroeconomic research.